**Credentials and region for a C# call to Claude on Bedrock**

A C# program that calls Claude Opus 4.6 through the US regional endpoint (CRIS) of Amazon Bedrock's `bedrock-runtime` can take its settings from the environment. The region comes from the `AWS_REGION` variable, which should name a region covered by `us.`, such as `us-west-2`. Credential loading may return null, and the code throws in that case.

```csharp
using Anthropic.Bedrock;
using Anthropic.Models.Messages;

AnthropicBedrockClient client = new(
    await AnthropicBedrockCredentialsHelper.FromEnv()
    ?? throw new InvalidOperationException("AWS credentials not configured.")
);

var response = await client.Messages.Create(new MessageCreateParams
{
    Model = "us.anthropic.claude-opus-4-6-v1", // Regional prefix
    MaxTokens = 256,
    Messages = [new() { Role = Role.User, Content = "Hello, world" }],
});
```

Keep the SDK pinned before API version `2026-10-21` for this model. The loader is `AnthropicBedrockCredentialsHelper.FromEnv()`, and it feeds `AnthropicBedrockClient`.